**Rust: is the last `.middleware()` call the outer wrapper?**

*I chain `.middleware(first).middleware(second)` on my Anthropic SDK client. I figured each new call wraps what came before, so `second` is outermost.*

It works the other way around. Anthropic SDK middleware runs in registration order, and each middleware wraps the one registered after it. Here `first` is the outermost layer, and `second` sits inside it.

A middleware's "before" code is whatever precedes its call to the next handler, which is `next.run(request)` in Rust. Its "after" code is whatever follows that call. The "before" code of `first` runs ahead of all other middleware, and its "after" code runs last. So `first` is the first middleware to see the outgoing request and the last to see the response.